**What can be edited on an organization webhook endpoint**

Five things can be edited on a Claude API webhook endpoint that belongs to an organization: its notes, the event types it receives, its label, whether it is delivering, and its destination. In the JSON body these are `description`, `enabled_events`, `name`, `state` and `url`, in that order. None is required, so `{}` is a valid body. They are the parameters of Update Organization Webhook Endpoint, a beta operation needing `anthropic-beta: webhooks-2026-10-07` and Anthropic's activation for the organization. HIPAA readiness makes it unavailable.